**How can a streaming agent tell that a backup model replied?**

An agent that streams turns on a Claude API message thread (a beta feature that stores the conversation) with server-side fallback enabled needs to know who wrote each reply. Begin with `stop_reason`: `"refusal"` and `"schema_enforcement_failed"` take priority and mean the thread shouldn't continue. Otherwise, read `usage.iterations` from the last `message_delta` event of the stream. With no sign of fallback there, the thread proceeds normally. The sign that a fallback model wrote the response is an entry called `fallback_message`.